**Postgres TLS verification fails when Claude apps gateway boots on AWS**

With `sslmode=verify-full` in its Postgres connection string, Claude apps gateway stops at startup on a TLS certificate verification error unless its container image trusts the RDS CA bundle. Trust can be missing for two reasons: the bundle file isn't in the image, or nothing directs the gateway to it. Because the fix lives in the Dockerfile, you rebuild the image, push it with a new tag, and redeploy. The Dockerfile needs one line that copies the bundle in and another that sets `NODE_EXTRA_CA_CERTS` to point at it.